**I installed a Claude Code plugin at project scope and pushed `.claude/settings.json`. My teammate pulled it, so she should have the plugin now, right?**

Not yet. Project scope in Claude Code enables a plugin for everyone who works in the repository through an entry in `.claude/settings.json`, and committing that file is the correct step. The commit turns the plugin on for your collaborators, but it doesn't download anything to their machines. Each collaborator also has to install it once per clone from their shell:

```bash
claude plugin install <name>@<marketplace> --scope project
```

Replace `<name>` with the plugin's name and `<marketplace>` with the name of the marketplace it comes from. If she makes a second clone later, she runs the command again in that clone.